# Worked example: watching a deployment over SSH with Claude Code

Dana connects to a remote server over SSH and runs Claude Code 2.1.75 there. She has several sessions open and wants this one to monitor a deployment.

**Labeling the session.** She runs `/rename` to give the session a name and `/color` to pick a prompt-bar color. Version 2.1.75 (March 13, 2026) added `/color` for all users, and it also began displaying the session name on the prompt bar when `/rename` was used.

**Scheduling the check.** Next she enters:

```
/loop 5m check the deploy
```

The `/loop` command came in version 2.1.71 (March 7, 2026) and runs a prompt or slash command on a recurring interval. That release also added cron scheduling tools for recurring prompts within a session.

**Fewer interruptions.** While checking, Claude runs `pgrep`, `lsof`, and `ss`. Version 2.1.72 (March 10, 2026) put those three on the bash auto-approval allowlist, together with `tput`, `fd`, and `fdfind`, to reduce permission prompts for common read-only operations. An earlier batch had joined in 2.1.71: `fmt`, `comm`, `cmp`, `numfmt`, `expr`, `test`, `printf`, `getconf`, `seq`, `tsort`, and `pr`.

**Saving the result.** Dana opens `/copy` and presses `w`. This key, added in 2.1.72, writes the focused selection directly to a file and bypasses the clipboard, which is useful over SSH.

**An off switch.** If scheduled cron jobs need to stop at once, the `CLAUDE_CODE_DISABLE_CRON` environment variable, also from 2.1.72, stops them immediately mid-session.